**We use Gusto. My understanding is that plan-payroll sets up the run in Gusto but leaves the final submit to me. Right?**

Yes. With Gusto connected, the plan-payroll chain in Anthropic's Small Business plugin stages the run in Gusto: the payroll-prep skill writes the inputs you approved using `update_payroll`, and `run_payroll` is never called, so you submit it yourself. One condition applies. Staging holds only when the connected source actually returned a roster and a schedule. If the source reports that employees exist but delivers none, payroll-prep stops the staging path, and the chain ends on a run sheet instead, with Claude stating that plainly.